**Q: Sizing our bootstrap endpoint for Claude for M365. I heard skill refreshes are throttled to one per 30 seconds per pane, so that's my ceiling, right?**

No, that throttle covers only some triggers. On third-party deployments, the extra call at New chat or a first message happens at most once every 30 seconds in each open pane, counted from the last time the pane read the skills.

Opening a list of skills always calls, unless an earlier call still awaits its answer or the skills are still loading. A `/` typed while Claude is replying calls when the reply ends.

A pane has one of these calls open at a time and ends it after 10 seconds without an answer. Nothing else limits how many a pane makes in a minute.